Where does a Claude API client get its credentials when the Go code mentions no key at all? It resolves them from the environment. The Go SDK uses an API key in `ANTHROPIC_API_KEY`, or a token in `ANTHROPIC_AUTH_TOKEN`, or a profile produced by `ant auth login`. The constructor that triggers this lookup is `anthropic.NewClient`, called without client options.

```go
import "github.com/anthropics/anthropic-sdk-go/v2"

client := anthropic.NewClient()
```